**Understanding how a client is charged**

A newly hired revenue operations analyst inherits a client whose charges she cannot explain. She needs to see what the client pays for, at what price and on what timetable, and the colleague who configured it in Sequence has left.

The Sequence connector for Claude has a feature for inspecting billing setup. It can explore billing schedules, products and price lists to show how customers are billed. The relevant tools fall into three groups:

- Billing schedules: `getBillingSchedule` and `listBillingSchedules`
- Products: `getProduct` and `listProducts`
- Prices: `listPrices`

Once the connector is added to Claude, she can ask in everyday wording how that customer is billed, and Claude can work with the schedule, product and price data in Sequence to answer her.